**Q: Our product ships on two clouds, Google-managed Claude Models on Google Cloud and Microsoft Foundry hosted on Anthropic. If I add late system instructions, will one cloud support fewer models than the other?**

They match. Claude Models on Google Cloud (Google managed) and Microsoft Foundry (hosted on Anthropic) both provide mid-conversation system messages, meaning `role: "system"` entries appended to `messages`, through the Messages API. The same thirteen models apply to each: Claude Fable 5.2, Claude Mythos 5.2, Claude Fable 5.1, Claude Mythos 5.1, Claude Fable 5, Claude Mythos 5, Claude Opus 5.6, Claude Opus 5.5, Claude Opus 5, Claude Opus 4.8, Claude Sonnet 5.6, Claude Sonnet 5.5 and Claude Haiku 5.5. Microsoft Foundry (hosted on Azure) is a separate option with a shorter list.